**Writing a parser for the Compliance API local session list. Which fields can be null, and what call produces the data?**

Within each session entry, expect `null` in `workspace_id` and `user.email_address`. The endpoint, available only to Claude Enterprise organizations, takes a GET with your Compliance Access Key in `x-api-key` and URL-encoded query parameters:

```bash
curl --fail-with-body -sS -G \
  "https://api.anthropic.com/v1/compliance/apps/sessions/local" \
  -H "x-api-key: $ANTHROPIC_COMPLIANCE_ACCESS_KEY" \
  -H "anthropic-version: 2026-10-21" \
  --data-urlencode "created_at.gte=2026-07-01T00:00:00Z" \
  --data-urlencode "limit=100"
```

The body has a `data` array and a `next_page` token. One entry looks like this; `tags` can also hold values such as `{"cost_code": "CC-4410"}`:

```json
{
  "type": "compliance_local_session",
  "id": "clls_01HyLqMnOpQrStUvWxYzAbCd",
  "organization_uuid": "9a1e0000-0000-0000-0000-000000000000",
  "workspace_id": null,
  "user": {
    "id": "user_01HqRsTuVwXyZaBcDeFgHiJk",
    "email_address": null
  },
  "product_surface": "claude_code",
  "created_at": "2026-07-08T09:15:43Z",
  "updated_at": "2026-07-08T09:52:10Z",
  "tags": {}
}
```